Candidates on a recruiting site often click "Next" halfway through the camera and connection test. Aisha, the front-end developer, asks what her code should do when someone leaves the page while the test is still running.

Her test uses the Zoom Probe SDK, Zoom's kit for web diagnostics. The Probe SDK runbook in the partner-built Zoom plugin, kept in Anthropic's knowledge-work-plugins repository, states the rule without exceptions: "Always stop active diagnostics before page unload/navigation." It covers the page being unloaded as well as the visitor navigating elsewhere.

The last step of the runbook's lifecycle names the calls for exit: `stopToDiagnose*` and `cleanup()`. Aisha therefore has the "Next" button, and every other way out of the page, stop running diagnostics first. The runbook also advises persisting a snapshot of the final report before cleanup.